When one Claude Code plugin works only while another is enabled, its `plugin.json` should declare that requirement. Writing just the other plugin's name, such as `"secrets-vault"`, looks it up in the declaring plugin's own marketplace. The string `"name@marketplace"` names the marketplace explicitly, and the object form `{ "name": "...", "marketplace": "...", "version": "..." }` adds a version as well. All three forms go in the `dependencies` array.

```json
{ "name": "deploy-tools", "dependencies": ["secrets-vault"] }
```